Day 1 is when the pipeline of add-on acquisitions should start, because add-on M&A, meaning bolt-on purchases that bring extra revenue and capabilities, is often the biggest lever for creating value in private equity. That is the position taken in the important notes of value-creation-plan, the skill for structuring post-acquisition plans in Anthropic's GitHub repository anthropics/financial-services.